**I'm going away next month, and a colleague told me the Airmail plugin gives Claude tools for vacation settings as well as account settings. Did she get that right?**

She did. The Airmail MCP server, which links Claude to the Airmail email client for macOS, lists a pair of vacation tools in the Claude marketplace: `get_vacation_settings` and `set_vacation_settings`. Account settings have a similar pair, `get_account_settings` and `update_account_settings`. Notice that the verbs differ between the two pairs, with "set" used for vacation settings and "update" used for account settings. A fifth tool in this group, `enable_disable_account`, carries both enabling and disabling an account in a single name.